**Retry loops that replay a token**

Retry code that resubmits the same identity provider JWT is a common source of opaque `401` errors in Workload Identity Federation on Claude Platform. A refresh that picks up an unrotated token has the same effect. In both cases the workload replays an assertion that was already exchanged, and if the JWT includes a `jti` claim only one exchange is allowed. Have the workload obtain a newly minted JWT before each exchange. To confirm the diagnosis, look in the Claude Console's authentication history for the reason `jti_reused`.